**Where a skill keeps templates for Claude to fill in**

Some files in a custom skill are raw material, not advice: a slide outline that Claude starts a deck from, an image it copies, a data file. Claude does not consult these for guidance the way it consults background documentation. It copies them or completes them. They belong in the skill's optional `assets/` folder, and the instructions in `SKILL.md` tell Claude which one to use:

```markdown
3. For slides, start from `assets/slide-template.md`.
```